**`prefix_mismatch_behavior` "error" on the token-counting endpoint**

`thinking.block_binding.prefix_mismatch_behavior` set to "error" makes the Claude API refuse a request whose replayed thinking block fails the preserved-thinking check, which compares the block's recorded conversation with the one sent. On models such as Claude Haiku 5.5, the refusal comes from `/v1/messages/count_tokens` just as it does from `/v1/messages`: an identical 400, accompanied by the unpublished `anthropic-thinking-prefix-mismatch` diagnosis header when that header is present. Applications that count tokens ahead of every request hit the error at the counting step.